`claude-haiku-5-5` identifies Claude Haiku 5.5, a model that Anthropic released on October 7, 2026. Its target is work that arrives in high volume and is sensitive to latency. Routing, classification, extraction, and subagent tasks are the typical cases. On the input side the model accepts both text and images, and its responses are text.